A marketing agency has four internal plugins with different audiences: a style guide everyone must keep, a brief template most people want, a niche video tool, and an unfinished experiment. The developer needs one access rule for each.

Installation settings in the Claude Enterprise Plugins API determine who can use an organization-owned plugin, and their four values match these cases:

| Value | Members see |
| --- | --- |
| `required` | Installed, cannot be removed |
| `auto_install` | Installed, can be removed |
| `available` | Can be installed on request |
| `not_available` | Hidden |

The values are carried in fields named `installation_preference`. On the plugin and marketplace objects they appear in `organization_installation_preference` and `default_installation_preference`. The developer sets one for the whole organization or for one group with `POST /v1/organizations/plugins/{plugin_id}/installation_settings/{target}`.